Anthropic does not open connections into your network in order to deliver work to a container you host for Claude Managed Agents. Work arrives the other way round: it waits in Anthropic's work queue, and the worker process that you run fetches it by long-polling. Because your worker reaches out and nothing dials in, connectivity for `self_hosted` environments is described as outbound-only.